**Hashing a memory locally**

A client can check whether its copy of a memory is stale, or supply a hash as a precondition when updating the memory, by computing SHA-256 over the UTF-8 bytes of the content itself. This works because the server does not normalize the content before hashing. The digest to match is lowercase hex and 64 characters long. In the Anthropic Terraform provider, the `anthropic_beta_memory` data source returns it as `content_sha256`, the same name the update precondition uses.